The founder of a small software company is the Owner of its Claude organization on the Team plan. She wants Claude answering in Slack by the afternoon and isn't sure how to link the two systems.

Claude Tag does this on Team and Enterprise plans, and its setup page at `claude.ai/admin-settings/claude-tag` guides her through it. The first step is pairing, which ties the Slack workspace to the Claude organization. In Slack she sends:

```
@Claude connect
```

That gives her a pairing code, which she enters on the setup page. She then sets a monthly spend limit, the cap on how much of the organization's funded usage balance Claude Tag can use. Finally she adds Claude to channels and launches. Only an Owner can carry out this setup.